# When to contact Anthropic, and when to fix it yourself, during EFS storage setup

Setting up an Amazon S3 bucket as customer-owned storage for Enterprise Frontier Safeguards (EFS, in beta) runs through the Claude Console's **Connect storage** dialog, which gives you the setup file and runs **Test setup**. Some problems belong with your Anthropic account team at once, some after a retry or a look, and some are yours to solve.

## Contact the account team now

- On Claude Platform, the workspace's Data retention page lacks **Safety Case and Transcript storage** although the **Enterprise Frontier Safeguards** card is selected.
- A CloudFormation deploy stopped at once on `Fn::Select` while you were updating a stack with another name. Keep that stack as it is.

## Try first, then escalate

- **Test setup** says that Anthropic couldn't run the test. Wait a few minutes and run it again. Report it if the message keeps returning.
- A CloudFormation deploy fails for a reason other than `Fn::Select`. Read the stack's **Events** tab in the AWS CloudFormation console, or run the two read-only commands below the deploy command in **Create in AWS**. If the reason remains unclear, send all of the output. Never collect it with `--debug`, since that output can include your AWS session token.

## Start on your own

- An immediate `Fn::Select` error in any other case signals a mismatch between the stack's name and `RoleDigest`. Nothing was changed, so run the dialog's command exactly as shown.
- Several checks fail together, the first beginning "Anthropic could not assume the verify role" and the others saying that a role "must have the setup template's trust policy". This can occur even when the bucket and roles were created exactly as described. Begin by reading your IAM role names.